Call frequency in the Haiku coding prompt follows task length. This Anthropic system prompt for the Claude API's beta advisor tool tells a Claude Haiku 4.5 executor to consult the stronger advisor model at least twice on tasks longer than a few steps: once before committing to an approach and once before declaring done. Short reactive tasks, where tool output just read dictates the next action, need no repeated calls. A consult is also due when errors recur, the approach is not converging, results don't fit, or a change of approach is under consideration.